A top-level `cache_control: { type: "ephemeral" }` on `client.messages.create` turns on automatic caching in the Claude API TypeScript SDK. "Top-level" means that the parameter sits beside `model`, `max_tokens` and `messages`. The API then caches the last cacheable block of the request. No other way of using prompt caching is simpler.

```typescript
const response = await client.messages.create({
  model: "claude-opus-5-6",
  max_tokens: 16000,
  cache_control: { type: "ephemeral" },
  system: largeDocumentText,
  messages: [{ role: "user", content: "List the open questions" }],
});
```